"Too Many Fixed Parameters," Trap #4 in the scientific-problem-selection skill of Anthropic's Bio-Research plugin, warns that fixing too many parameters at the outset of a research project creates a poor technique-application match. Its example of over-constraining reads: "I will use spatial transcriptomics to study antigen-presenting cell and T cell interactions in the tumor microenvironment." That statement fixes the technique, the cell types and the context, so the project fails if any assumption fails. The self-check asks whether the user has fixed more than 2 parameters before starting.